**Checking only the last model isn't enough**

Looking at just the most recent model can give the wrong picture of what reasoning carries over. Take a history with thinking blocks from Claude Fable 5.1 and then Claude Opus 5.5, headed for Claude Opus 5.6: the Opus 5.5 blocks are read, and the Fable 5.1 blocks are not. Preserved thinking decides this per source model, so run one check for each model in the history. The model-pair rules are identical across platforms, whether Microsoft Foundry or Claude Platform on AWS.